**Q: My manager asked me to try Claude this week, and honestly I don't know what to type or how to get it working on my own documents. Where should I begin?**

Open "Getting started with Claude" on Claude Academy, one of its "Start here" resources. It addresses both of your worries.

It covers three things. The first is what Claude can do, so you know which tasks are worth bringing to it. The second is how to write your first prompt, which is the message or instruction you send to Claude. The third is how to set up a task with your own files and tools, and that part speaks directly to your question about documents.